**Reference: tools of the Fullstory connector for Claude**

The Fullstory connector, listed on the Claude marketplace as "Product analytics with receipts," lets Claude build segments, compute metrics and analyze conversions from Fullstory behavioral data, and then fetch the real sessions that back the figures up. Its tool names fall into four groups by prefix.

| Prefix | Tools |
|---|---|
| `build_` | `build_dashboard`, `build_funnel`, `build_journey`, `build_metric`, `build_multi_metric`, `build_segment` |
| `compute_` | `compute_dashboard`, `compute_funnel`, `compute_journey`, `compute_metric` |
| `discover_` | `discover_groups`, `discover_org_context` |
| `get_` | `get_dashboard`, `get_funnel`, `get_funnel_sessions`, `get_journey`, `get_managed_funnels`, `get_metric`, `get_multi_metric_sessions`, `get_opportunities`, `get_opportunity`, `get_opportunity_stats`, `get_pages`, `get_segment` |

Six of these tools begin with `build_`, four with `compute_`, two with `discover_` and twelve with `get_`.

Two capabilities in the listing describe the building and computing work in plain terms. First, users can build segments, metrics and funnels in their own words, while Claude discovers their pages, elements and events so that questions map to the actual product. Second, Claude computes on demand. The listing names counts, rates, trends, funnels, journeys, dashboards and friction breakdowns, with breakdowns available by device, browser, geography or user property.